**Q: Claude Code used to show me an error whenever a long answer hit the output limit. I split my requests into tiny pieces to avoid it. Do I still need to?**

That error was addressed in Claude Code 2.1.0, released January 7, 2026. The release changed what happens when a response is cut off by the output token limit, which is the cap on how much text one response can contain. Instead of showing an error message at that point, Claude Code had Claude continue the response automatically. If a cut-off response still ends in an error for you, check whether your installation is older than 2.1.0:

```bash
claude --version
```